The beta value `mid-conversation-system-clear-at-2026-08-21` is what lets a Claude system message apply at the scope of a turn. Code targeting Vertex AI or Amazon Bedrock passes it as a beta, and the Claude API, Claude Platform on AWS and Microsoft Foundry require it too. Claude Sonnet 5 cannot use the capability, because the model list is shared with mid-conversation system messages, which covers models such as Claude Opus 4.8, Mythos 5.1 and Haiku 5.5. These are turn-scoped system messages, also known by the field `clear_at`.